A developer who needs JSON that conforms to a schema can't get it from Claude Fable 5.2 by forcing a tool call. First check whether the organization uses customer-managed encryption keys. If it does, leave `strict` out and validate tool input in application code, because Claude Fable 5.2 and Claude Mythos 5.2 offer neither alternative there. Otherwise, use JSON outputs, or combine these two settings for strict tool use:

```json
"tool_choice": {"type": "auto"}
```

```json
"strict": true
```

Together, the two alternatives are known as structured outputs.